Tomás manages the privacy program at a retailer that recently added a new email tool and a new help desk. He wonders whether an assistant drafting replies to customer data requests will know where to search.

The dsar-response skill in the privacy-legal plugin of Anthropic's claude-for-legal repository reads the `## DSAR process` section of this file:

```
~/.claude/plugins/config/claude-for-legal/privacy-legal/CLAUDE.md
```

That section holds the systems list (every place user data lives), the identity verification method, the response SLA, and who handles routine requests versus who gets escalated. If the systems list is empty or stale, the skill tells Claude to flag it, because a complete Data Subject Access Request (DSAR) can't be done without knowing where to look. For Tomás, the practical step is adding both new tools to the systems list.